**The nested object that a résumé parser forgot**

A job board extracts work history from uploaded résumés. Its developer closed the top level of the schema to extra keys but left the inner job entries open, hoping that Claude might add useful details there.

Structured outputs, the Claude API feature that holds a response or tool input to a JSON schema, don't allow that. Every object needs `additionalProperties: false`, including objects inside arrays and other objects. Any other value, whether `true` or a schema for the extra keys, is not supported.

```json
{
  "type": "object",
  "properties": {
    "jobs": {
      "type": "array",
      "items": {
        "type": "object",
        "properties": {
          "employer": {"type": "string"},
          "notes": {"type": "string"}
        },
        "additionalProperties": false
      }
    }
  },
  "additionalProperties": false
}
```

Extra details need a named property of their own, such as `notes` above.